The Azure MCP Server, according to its listing on the Claude marketplace, gathers every Azure MCP tool into one server; the listing's words are "All Azure MCP tools in a single server." MCP is short for Model Context Protocol. The listing also says that the server implements the MCP specification, which it links to at modelcontextprotocol.io, and that the aim is "to create a seamless connection between AI agents and Azure services."